**Human admins on a Claude apps gateway**

*Our finance ops people need to manage spend limits on the Claude apps gateway. I'd planned to issue each of them an API key. Is that the right approach?*

API keys are meant for machines. For people, use `admin_groups` in the `admin` block of `gateway.yaml`, which lists group names from your identity provider (IdP):

```yaml
admin:
  admin_groups: [platform-finops]
```

Anyone whose normal gateway JWT has one of these names in its `groups` claim receives full admin access, both read and write, with no API key involved. Their actions are audited as `oidc:<sub>`. Check the list for blanks before you deploy, because an empty entry in `admin_groups` stops the gateway at boot.